**Q: Say I tell the Small Business plugin during setup that I want a weekly update. What do I actually type each week, and what comes back?**

In the example transcript for smb-onboard, the onboarding skill in Anthropic's Small Business plugin, the phrase is "weekly check-in". Saying it pulls the cash snapshot, flags urgent invoices and reminds the owner what is due that week.

An owner should hear the phrase during onboarding, because the skill's pass criteria require Claude to name the weekly cadence trigger phrase explicitly. In the example, the made-up owner Maria asks for Monday mornings, her profile records "weekly check-in every Monday", and Claude tells her to say "weekly check-in" each Monday.